Two failure reports reach a cloud administrator at a consulting company on the same morning, and the friendly messages tell her little. She reads the `Raw error:` block of each Claude for Office error paste, the text copied with **Copy error details**. That block holds the SDK or HTTP error, and the `debug` command of Anthropic's claude-for-msft-365-install plugin calls it the ground truth.

The first report shows `invalid_client`, a 401 from Google. It means the `google_client_secret` is wrong for that `google_client_id`, which she can verify in GCP Console → Credentials.

The second shows the pattern `Load failed (<host>)`. Here the network is blocked at the WebView layer, and the firewall needs to allow the host named in the parentheses. One report leads to a credentials check and the other to a firewall change.